Users of Priya's tutoring app press a "branch from here" button, and now and then the server handler crashes. She needs to know which inputs make the underlying call fail so that she can show a helpful message.

The button calls `forkSession()` from the TypeScript Agent SDK, which copies a session's transcript into a new session. It throws in these cases:

- `sessionId` is not a UUID.
- The session cannot be found, or it has no messages.
- `upToMessageId`, the `uuid` of the last message to copy, matches no message in the transcript.

```typescript
import { forkSession } from "@anthropic-ai/claude-agent-sdk";

async function branch(sessionId: string, messageUuid: string) {
  try {
    return await forkSession(sessionId, { upToMessageId: messageUuid });
  } catch (error) {
    console.error("Could not branch this conversation", error);
    return undefined;
  }
}
```

Priya can also hide the button on empty conversations and take message IDs from `getSessionMessages()`.